**We're on GCC, so I should register the Microsoft 365 connector app in the government Entra portal, correct?**

Only if your tenant is GCC High or DoD. Standard Microsoft 365 GCC (Government Community Cloud) runs on the commercial Microsoft Entra service. For the Claude Desktop Microsoft 365 connector in Claude for Government, a GCC tenant registers the app at `entra.microsoft.com` and keeps **Azure cloud** at **Commercial** on the Config page.

GCC High and DoD tenants are on the Azure Government cloud. They register at `https://entra.microsoft.us` or `https://portal.azure.us`, then pick the matching **Azure cloud** value on the Config page: **US Government GCC-High** or **US Government DoD**.